If local configuration such as a `.env` file is missing from a directory that `claude --worktree` created through a custom hook, the hook script is the place to copy it. A custom creation hook in Claude Code replaces git's default worktree handling, so the usual automatic copying doesn't happen. The hook responsible is `WorktreeCreate`, and the file that goes unprocessed while it is configured is `.worktreeinclude`.